`review-responses/` is the one folder where a Safety Case team needs both kinds of access in an Enterprise Frontier Safeguards (EFS, in beta) bucket on Google Cloud Storage. Creating files there is how the team responds. It's also on the list-and-read set used for review, along with `transcripts/`, `review-cases/`, `review-summaries/`, and `review-notices/`. All five sit in your organization's folder. Keep read access to those five, and give create access on `review-responses/` alone.